**How to connect Claude Code to a Claude Pro, Max, or Ultra plan**

Claude Code is Anthropic's coding tool. It gives you access to Claude models directly in your terminal or a supported IDE, so you can delegate complex coding tasks while keeping transparency and control. An individual Pro, Max, or Ultra subscription includes both Claude (the web, desktop, and mobile apps, suited to writing, research, and analysis) and Claude Code (suited to terminal-based coding workflows). These steps are for individual subscribers. Members of a Team or Enterprise organization have separate instructions.

1. Confirm that your Pro, Max, or Ultra subscription is active.
2. Install Claude Code.
3. When Claude Code prompts you during setup or first use, log in with the credentials you already use for Claude. This login links the subscription to Claude Code.

If Claude Code is already signed in through a Claude Console pay-as-you-go (PAYG) account, switch to your subscription by running this command inside Claude Code:

```
/login
```

**Adding an IDE.** The same plan covers Claude Code in supported IDEs, including VS Code, Cursor and other VS Code forks, and JetBrains IDEs such as IntelliJ and PyCharm. Install the extension for your IDE and log in with the Claude credentials you used in the terminal.

**Watching your usage.** Work in the terminal, in an IDE, and in the Claude apps all counts against the same usage limits. You will see warning messages as you approach any limit, and you can check your remaining allocation from within Claude Code:

```
/status
```